If the task is to change an Office file directly while it is open, or to bring what was established in one app into the next app, the right choice is Claude inside Microsoft 365. This add-in runs in Word, Excel, PowerPoint and Outlook. Claude Cowork is the alternative for a different situation, where many sources feed a finished deliverable.